A developer who wants to handle dynamic application security testing (DAST) from within Claude Code can find a plugin for HawkScan in the Claude marketplace. Its stated purpose is to "Configure, run, and interpret HawkScan DAST results inside Claude Code." The plugin is named StackHawk HawkScan, and its listing page is claude.com/marketplace/plugins/stackhawk-hawkscan.